Eligibility for zero data retention and eligibility for HIPAA readiness are both granted to direct prompting of Claude models, the first with restrictions for Covered Models. A reader who wants to know exactly where those terms apply needs an endpoint path, and there is only one in the Messages API's list of applicable endpoints. That path is `/v1/messages`. The Messages API's data handling terms mention no other endpoint, so they say nothing about the status of other paths.